Four tool names appear for the connector that lets Claude query, create, update, and delete Zoho CRM records, customize modules and fields, and manage workflow rules. They are `ZohoMCP_executeTool`, `ZohoMCP_getFeatures`, `ZohoMCP_getSchema`, and `ZohoMCP_listTools`. Together they make up the Tools list on the Claude marketplace page for the Zoho CRM connector.